**Get Plugin** is an endpoint of the Claude Plugins API, called as `GET /v1/organizations/plugins/{plugin_id}`. It retrieves one Plugin, identified by the ID placed in the path, and returns it as a `BetaPlugin` object. Like the rest of the Plugins API, the endpoint works only for Claude Enterprise organizations. Claude Platform (Claude Console) organizations cannot use it, and neither can organizations with HIPAA readiness enabled.